**Q: Zoom web embed is eating CPU. What do I need to know before debugging?**

The Zoom plugin in Anthropic's knowledge-work-plugins repository, in its Meeting SDK reference "Web: Performance and CPU (Meeting SDK)", says to clarify three things about the integration first. One is which of the Meeting SDK's web integration styles is in use, Client View or Component View. Another is how many participants are expected and whether gallery view is required. The third is the target devices, for which the reference gives low-end laptops, thin clients and mobile browsers as examples. The reference puts these questions ahead of its general levers and practical checks.